**Q: Our SOC lives in Splunk, but the platform folks use Datadog. Do we have to pick one for Claude Cowork's telemetry, or need some special connector?**

You can feed both. Claude Cowork's OpenTelemetry (OTel) output, available on Team and Enterprise plans, works with any standard OTel collector, and you can route events to multiple destinations at once by configuring that collector accordingly.

Common destinations include:

- SIEM platforms such as Splunk and Cribl
- Log aggregation systems such as Elasticsearch and Loki
- Columnar stores such as ClickHouse
- Observability platforms such as Honeycomb and Datadog

In your case, point Cowork at your collector and set the collector up to send events to both Splunk and Datadog.